Every Monday, the owner of a small bookkeeping practice opens several reporting screens, copies figures into a notebook, and still cannot say whether her marketing is bringing in clients. She has plenty of numbers and no explanation.

Anthropic's growth-pulse skill, part of the Small Business plugin in the anthropics/knowledge-work-plugins repository, was written around this complaint. Its instructions note that owners describe pulling numbers from three dashboards and trying to find the story themselves. The skill therefore sets its goal in these words: "The story is the deliverable here — not the dashboards."

What the bookkeeper is meant to receive is one page that answers two things: whether the growth engine is working, and what to do about it this week. The figures from her connected tools feed that page, and the work of interpreting them is assigned to Claude so that it no longer falls to her.